**Help desk log: five tickets that mentioned tags or spend**

Project tags are a Claude Enterprise beta feature that labels claude.ai projects so that usage and cost reports group by label. These tickets reached the admin queue in one week.

**Ticket 1: "Change how Claude is configured in Slack. Is that the tags feature?"**
Redirected. Claude's settings in Slack are changed with the Claude Tag API. The names sound alike, but those settings have no connection to project tags.

**Ticket 2: "Give every member a spend limit."**
Redirected to the Spend Limits API, which handles per-member limits. Project tags classify usage and cost.

**Ticket 3: "Six projects belong to one program. Can we see their combined cost?"**
Accepted. One total for a group of projects is a need that project tags meet, as is charging spend back to a cost center, a client-matter number or some other code.

**Ticket 4: "Our codes live in the accounting system, and we have more projects than anyone can label manually."**
Accepted. Both conditions point to the Admin API. The requester's own system can set each project's tags, which keeps claude.ai matched to the codes held elsewhere and removes the hand tagging.

**Ticket 5: "Our API team works in a Claude Console organization and wants the same breakdown."**
Redirected. Project tags apply to Claude Enterprise organizations. In Claude Console, the Usage and Cost Analytics API provides a cost breakdown by workspace.